**Code review: a Workspace update script for Claude Platform on AWS**

The submitted script calls the beta Update Workspace endpoint with curl:

```bash
curl https://aws-external-anthropic.$AWS_REGION.api.aws/v1/organizations/workspaces/$WORKSPACE_ID \
    -H 'Content-Type: application/json' \
    -H 'anthropic-version: 2026-10-21' \
    --aws-sigv4 "aws:amz:$AWS_REGION:aws-external-anthropic" \
    --user "$AWS_ACCESS_KEY_ID:$AWS_SECRET_ACCESS_KEY" \
    -d '{"name": "Workspace Name", "user_profile_id": "uprof_01SDCCSbTxrXDpWc1phhtcfK"}'
```

*Comment 1.* The URL, the SigV4 signing options and the two headers are right. Anthropic's example for this platform sends two headers that are missing here, so please add them:

```bash
    -H "x-amz-security-token: $AWS_SESSION_TOKEN" \
    -H "anthropic-workspace-id: $ANTHROPIC_AWS_WORKSPACE_ID" \
```

*Comment 2.* The body attaches a user profile, which cannot be replaced or removed afterward, and nothing inspects the response. The endpoint has HTTP 400 codes that name user profiles or external keys: `user_profile_not_found`, `user_profile_cleared`, `key_profile_mismatch`, `external_key_validation_failed` and `external_key_validation_timed_out`. Log the value of `error.details.error_code` so that these can be told apart.

*Comment 3.* Two settings change in one request, so a failure can be partial. With `workspace_changed_concurrently` (HTTP 409), another request changed the Workspace and ours left the setting named in `field` as it is. The error's `message` states which of our other changes are in place. Print both values, then read the Workspace and send the request again if we still want the change.

*Comment 4.* The handler should cover the remaining statuses too. This endpoint uses 403 for one code, `sandbox_egress_restricted`, and 503 for two, `authorization_check_unavailable` and `change_outcome_unknown`.